Does an existing Compliance API integration need new paging or date code to handle records of Anthropic personnel access? It does not. The Activity Feed treats those records like its other activities: the envelope still holds `has_more`, `first_id`, and `last_id`, pages advance the same way, and `created_at.gte` with `created_at.lt` still bounds the dates. What differs is the extra set of access-specific fields added to the standard Activity fields on each `anthropic_access` activity, the Access Transparency event type.